**Two trackers compared: gaps and comments in Regulatory Legal**

The Regulatory Legal plugin for Claude has two tracking skills, named gaps and comments. One follows open policy gaps. The other follows comment periods on an NPRM, a notice of proposed rulemaking.

| | gaps | comments |
|---|---|---|
| Command | `/regulatory-legal:gaps` | `/regulatory-legal:comments` |
| What it covers | Gaps that are flagged and not yet closed | Open NPRM comment periods |
| When to use it | The user asks "what gaps are open", "gap tracker" or "remediation status" | An NPRM has a comment window open |
| Actions | Close a gap with `--close GAP-ID`, or risk-accept one with `--accept` | Review comment periods, log decisions, track deadlines |

The decisions recorded by the two skills differ. With gaps, the user chooses between closing an item and accepting its risk. With comments, the user needs to surface deadlines and decide whether to file, and the skill logs the decision.

Both commands rest on a third skill, gap-surfacer. It is a reference skill that supplies the shared gap- and comment-tracker framework. Its work includes keeping open policy gaps alongside their remediation status and taking in gaps from policy-diff.

A short test separates the two trackers. A question about something flagged that remains unresolved belongs to gaps. A question about a proposed rule whose comment window is still open belongs to comments.